Priya runs the network for a logistics firm. She pointed every laptop running Claude Desktop on 3P at the company proxy, yet the firewall log still shows some of those laptops reaching outside hosts without passing through it.

Claude Desktop's proxy configuration cannot close that gap, because a proxy setting is routing, not enforcement. Nothing in it prevents a process on the device from connecting directly when the network permits it. A PAC (proxy auto-configuration) script adds another way to miss the proxy: on an open network, a script that is misconfigured or unreachable can quietly result in direct connections.

The guarantee Priya wants comes from the network itself. She blocks direct egress at the firewall or secure web gateway and allows only the proxy. Once that rule is in place, traffic from these devices can leave only through the proxy.